# Worked Example: Connecting Cloud Recording to a Zoom Video SDK Delegate on Windows

The partner-built Zoom plugin in the anthropics/knowledge-work-plugins repository includes a Windows Video SDK example that controls cloud recording, which saves session recordings to Zoom's cloud storage. Recording logic sits in `RecordingManager`, the example's own wrapper class. A delegate, the class whose callbacks receive session events, drives that wrapper.

```cpp
class MyDelegate : public IZoomVideoSDKDelegate {
private:
    RecordingManager* m_recordingManager;
    
public:
    MyDelegate(IZoomVideoSDK* sdk) {
        m_recordingManager = new RecordingManager(sdk);
    }
    
    void onSessionJoin() override {
        // Start recording when session begins
        if (m_recordingManager->CanStartRecording()) {
            m_recordingManager->StartRecording();
        }
    }
    
    void onSessionLeave() override {
        // Stop recording before leaving
        if (m_recordingManager->IsRecording()) {
            m_recordingManager->StopRecording();
        }
    }
    
    void onCloudRecordingStatus(RecordingStatus status,
                                IZoomVideoSDKRecordingConsentHandler* handler) override {
        m_recordingManager->OnRecordingStatus(status, handler);
    }
    
    void onUserRecordingConsent(IZoomVideoSDKUser* user) override {
        std::wcout << L"User gave recording consent: " 
                   << user->getUserName() << std::endl;
    }
    
    // ... other callbacks
};
```

`MyDelegate` derives from `IZoomVideoSDKDelegate`. Its constructor receives an `IZoomVideoSDK*`, builds a `RecordingManager` from it and stores the result in the member `m_recordingManager`.

Both session overrides are guarded by a check. On join, `StartRecording()` runs only when `CanStartRecording()` succeeds. On leave, `StopRecording()` runs only when `IsRecording()` returns true, so a session with no active recording makes no stop call.

Changes in cloud recording status reach the application through `onCloudRecordingStatus`, which carries a `RecordingStatus` and a pointer to an `IZoomVideoSDKRecordingConsentHandler`. The delegate does no work of its own here and hands both values to `RecordingManager::OnRecordingStatus`.

The last override, `onUserRecordingConsent`, receives an `IZoomVideoSDKUser*` for a user who gave recording consent. The example reads that person's name with `user->getUserName()` and prints it through `std::wcout`.